**A colleague told me `/write-query` treats `SELECT *` as fine for production as long as there's a WHERE clause somewhere. Is that true?**

No. The performance rules of the `/write-query` skill, in Anthropic's Data Analyst plugin, say never to use `SELECT *` in production queries and to specify only the columns that are needed. The position of the WHERE clause matters too. The skill tells Claude to filter early, which means pushing WHERE clauses as close to the base tables as possible. A third rule is to use partition filters when they are available, especially date partitions.